Replying to a waiting subagent in Claude Managed Agents (beta) takes no routing work on your side, because the server sends the response on to the right session thread. What you choose is the event type. If the subagent asked for permission to run a tool call, post an event that carries `tool_use_id`, of type `user.tool_confirmation`. If it called a custom tool and awaits the result, post one that carries `custom_tool_use_id`, of type `user.custom_tool_result`.